Mateo leads platform engineering at a translation agency. His team put their Claude Agent SDK agent in a container and declared the security work finished. He is uneasy, because the agent handles files from unknown senders and a single control now carries all the weight.

For high-security Claude Code and Agent SDK environments, the principle is defense in depth, meaning several controls are layered to provide additional protection. The options include container isolation, network restrictions, filesystem controls and request validation at a proxy. Mateo's team has the first of these. They could add limits on where the agent connects, limits on which files it can touch, and a proxy that validates requests. No fixed recipe applies to everyone: the right combination depends on the deployment's threat model and its operational requirements, so Mateo starts by writing those down.